**Q: I'm filtering the Compliance API feed for new workspace rate limits and can't find a "created" type. Are new limits not logged?**

They are logged. The type `platform_workspace_rate_limit_updated` fires both when a workspace rate limit is first created and when an existing one is changed. Removing a limit produces `platform_workspace_rate_limit_deleted`.

If you are tracking workspace configuration more broadly through `GET /v1/compliance/activities`, add two more values to `activity_types[]`. An update to the workspace itself shows up as `platform_workspace_updated`, and turning on a workspace's zero data retention override shows up as `platform_workspace_inference_data_retention_enabled`.